# Code review: a Docker Compose upgrade script for self-hosted Claude Managed Agents

A colleague submits this draft for preparing release 0.20.0. It runs from the old Compose directory, and the stack uses both an override file and an egress file.

```bash
export COMPOSE_FILE=docker-compose.egress.yml
releases="<directory>"
tar -xzf "$releases/<archive>.tar.gz" -C "$releases"
cp * .env "$releases/<archive>/compose/"
```

**Line 1 lists too little.** `COMPOSE_FILE` must name every file, including `docker-compose.yml` and any `docker-compose.override.yml`. If the stack has a custom project name, also export `COMPOSE_PROJECT_NAME`.

**`keep-names.sh` is missing.** That script records your database and volume names in `.env`, so that the new stack finds your data. It runs before `.env` is copied, from the old Compose directory, while the old stack is running.

**`cp *` overwrites new files with old ones.** Doing so discards the new release's changes. Copy `.env` and `compose.config.yaml`, then any files that you added yourself, checking relative paths in your own Compose files. For other files from the old archive that you edited, repeat the edits in the new versions.

The corrected commands:

```bash
export COMPOSE_FILE=docker-compose.yml:docker-compose.override.yml:docker-compose.egress.yml
releases="<directory>"
tar -xzf "$releases/<archive>.tar.gz" -C "$releases" &&
sh "$releases/<archive>/compose/keep-names.sh" && cp .env compose.config.yaml "$releases/<archive>/compose/"
```

Here `<directory>` is the full path of the directory holding the archive, and `<archive>` is its file name without `.tar.gz`.

**Where later setting changes go.** On Docker Compose, server settings live in `compose.config.yaml`. Instructions written for Kubernetes differ: there, server settings sit under `server.config` in the server values file, and chart values sit outside `server.config`.